**FAQ: caching and token accounting in the Anthropic Java SDK**

*When did automatic caching reach the Java SDK?*
Version 2.15.0 (2026-02-19) added top-level cache control, which is also called automatic caching. That release added claude-sonnet-4-6, deprecated haiku-3 and gave the client a connection pooling option.

*Is cache diagnostics part of the same release?*
No. Support for cache diagnostics was added in 2.32.0 (2026-05-13), almost three months later, and it was added as a beta. MCP tool helpers and the `BetaManagedAgentsSearchResultBlock` types shipped with it.

*Which version introduced token budgets?*
Token budgets arrived in 2.26.0 (2026-04-16), in the release that added claude-opus-4-7 and user_profiles.

*Can a streaming client see thinking token counts?*
The thinking-token-count beta provides estimated tokens in thinking block deltas, the incremental pieces of a thinking block sent when streaming. The Java SDK added support in 2.34.0 (2026-05-21). The numbers are estimates, and the feature applies to streaming.

*Where did `usage.output_tokens_details` come from?*
It was added in 2.35.0 (2026-05-28), a week after the thinking-token-count beta. Version 2.35.0 also added claude-opus-4-8 and mid-conversation system blocks. Client support for `system.message` streaming events did not come with it; that followed in 2.44.0 (2026-06-24).

*What is the earliest release with all of these caching and token features?*
Version 2.35.0. It came after top-level cache control (2.15.0), token budgets (2.26.0), the cache diagnostics beta (2.32.0) and the thinking-token-count beta (2.34.0), and it added `usage.output_tokens_details` itself. Two of those five, cache diagnostics and thinking-token-count, entered the SDK as betas.